**Keeping a Claude API key off the Java command line**

On a computer with several users, someone else might be able to see the command that launched your program. For that reason, a credential configured outside the code of an Anthropic Java SDK application should go into its environment variable, such as `ANTHROPIC_API_KEY` or `ANTHROPIC_AUTH_TOKEN`, and not into a `-D` flag. When you make that move, remove the old flag as well: if both forms are present, the system property (for example `anthropic.apiKey`) takes precedence over the environment variable that corresponds to it.